`[verify]` and `[verify-pinpoint]` are citation tags in `litigation-legal`, the Litigation Counsel Plugin of Anthropic's claude-for-legal repository. They mark a citation that came from the model's knowledge or from web search, and such a citation should be checked against a primary source before anyone relies on it. A citation retrieved through the research connectors CourtListener, Trellis, Everlaw or Aurora is instead tagged with its source and can be traced back. The plugin tiers citations this way so that verification time goes where it matters.